Annika got an odd result in a Claude Code session and wants a teammate to repeat the very same request. She wonders whether her saved session record holds enough detail, since the visible conversation is only part of what was sent.

From Claude Code 2.1.300, it does. That release changed local session transcripts, the records of a session kept on the user's machine, to also record three things for each API request: the system prompt, the tools and the parameters. The stated purpose is that a transcript the user chooses to share can reproduce a request exactly.

Annika can pass along a transcript from a session run on 2.1.300 or later, knowing that it includes those system prompts, tool lists and parameters alongside the conversation. Whether to share it is her choice.